If spending has blocked your requests on Claude Platform on AWS, the status code points to the fix. With HTTP 400, raise or remove the monthly amount that an admin chose for the organization or a workspace, because the cause is a self-set spend limit. With HTTP 429, only a move to a higher usage tier brings access back early, because the cause is the tier's monthly spend cap. Doing nothing leaves requests failing in both cases until the next month begins, at 00:00 UTC on its first day.